**Getting a server's tool list into the admin console**

Aisha manages Claude Desktop on 3P from the Enterprise Admin Console. To set permissions on the HR connector, she has been asking its developer to send tool names over chat.

With the console and Claude Desktop 20.10192.0 or later, she can copy the tools of a managed MCP server (an administrator-deployed connector) herself:

1. Save the entry in the console, restart Claude Desktop, and sign in to the server if it requires that.
2. In Claude Desktop, open the server's page under **Plugins** and click **Copy tools**.
3. In the console, open the entry on the **Connectors** page under **Desktop 3P**, and paste into the box under **Tool permissions**.
4. Pick a rule for each tool or group, then click **Save changes**.

The console lists only the tools that existed at copy time, so Aisha copies them again whenever the server's tools change.